# Pull request description: switch the research agent to Claude Mythos 5.2

**Blocked until:** someone confirms that our organization has access to Claude Mythos 5.2. This model is the counterpart to Claude Fable 5.2 and is offered to organizations verified through Anthropic's verification programs, such as the Cyber Verification Program. The confirmation has to come before the model ID changes.

**Changes to the Python Messages API client**

```python
model = "claude-mythos-5"  # Before
model = "claude-mythos-5-2"  # After

tool_choice = {"type": "any"}  # Before
tool_choice = {"type": "auto"}  # After
```

1. *Tool choice.* Claude Mythos 5.2 returns a 400 error for forced tool choice, in either the `any` or the `tool` form. We now send `auto`, name the tool in the instruction, and set `strict: true` on the tool so that calls match its schema. One code path forced a tool purely to obtain schema-valid JSON, and it now uses JSON outputs. Reviewers reusing this code should know that organizations with customer-managed encryption keys have neither strict tool use nor JSON outputs on Claude Mythos 5.2 or Claude Fable 5.2.
2. *Computer use.* We don't run on Amazon Bedrock, the one platform where `computer_20251124` avoids a 400 error on this model. The agent declares `computer_toolset_20260801`, and its loop is updated for the toolset.

**Conversations in flight**

Sessions started on `claude-mythos-5` can continue on the new model with their reasoning intact, since Claude Mythos 5.2 reads the `thinking` blocks that Claude Mythos 5 wrote.

**If we revert**

Claude Mythos 5 cannot read blocks from Claude Mythos 5.2. The API drops them and the request succeeds, so a revert raises no error for those blocks. The affected sessions carry on without the reasoning that Claude Mythos 5.2 produced.